**Can I look at a file Claude Code mentions without leaving the terminal session?**

Yes, if you use fullscreen rendering, the research-preview renderer for the Claude Code CLI that adds mouse support (switch to it with `/tui fullscreen`). Click an underlined file path in Claude's reply, or a file link in a tool call, and a file from your working directory opens beside the conversation.

Three conditions apply. You must be working in a git repository. Your terminal must be 110 columns wide or wider, and it can't be the VS Code integrated terminal. Finally, the feature needs Claude Code v2.1.335 or a later version.